For a Model Context Protocol (MCP) SDK to handle tool results that are arrays or primitives as well as objects, its result type must admit every valid JSON value. SEP-2106, the Final MCP proposal created on 2026-01-06, asks SDK implementations to make that update to their `structuredContent` types, and then to bring their JSON Schema definitions in line with it and with the relaxed `inputSchema` and `outputSchema`, the schemas for tool arguments and results. TypeScript code that reads properties from the field stops type-checking once it becomes `unknown`, unless a narrowing guard is added.